The number against target comes first, then top wins, top risks and next quarter's plan: that is the order of the editable QBR deck in one of Anthropic's examples for Claude Artifacts. The user gets it by connecting Salesforce and asking Claude to pull Q3 pipeline, closed-won and churn for their accounts. Anthropic credits the deck to Claude Slides.